Redacting a real statement does not make it acceptable as demo material for Claude for Financial Advisors. Contributors and adapters are told never to paste real statements, holdings, names or account numbers into the repository in any form, and whatever serves as a demo has to be clearly fictional. The plugin's contributing guide states this design rule as "No client data in the repo."